**Q: If I ask Claude to kick off an NDA request in Chamelio, it checks the details with me before anything starts, correct?**

Correct. The Chamelio connector lets Claude start a new workflow run, and a request for a non-disclosure agreement (NDA) is the example Chamelio uses. The run starts after Claude confirms the values with the user. A prompt from Chamelio's marketplace listing shows how such a request might be phrased: "start a new NDA request for Anthropic". Starting a workflow run is different from acting on a contract. According to Chamelio, the connector never approves, signs, edits or deletes contracts, and each of its tools runs as the signed-in Chamelio user.